Two tasks that edit the same files should be done in sequence inside one Claude Code session, while tasks that touch different files can each go to a session of their own. To tell the two cases apart, the engineer reads the plan made in plan mode and looks for the places where the work is independent. This rule for dividing work among parallel sessions comes from The AI-native SDLC playbook, Anthropic's guide to the software development lifecycle, which Louis Claxton authored and which carries the date August 21, 2026.